**Finding the people who saved nothing**

A training coordinator at a publishing house plans a workshop on personalizing Claude and wants to invite staff who haven't written any standing instructions. The list her administrator exported leaves out exactly those people.

This is the default behavior of the Claude Compliance API's `GET /v1/compliance/organizations/{org_uuid}/user_preferences` endpoint (beta, Enterprise organizations only). It lists only members who have set at least one of two values: "Instructions for Claude" or the Cowork "Global instructions". The `include_unset` query parameter, false by default, widens the list. When it is true, every current member appears, with `null` for each value they have not set.

```bash
curl "https://api.anthropic.com/v1/compliance/organizations/$ORG_UUID/user_preferences?include_unset=true" \
    -H 'anthropic-version: 2026-10-21' \
    -H "Authorization: Bearer $ANTHROPIC_COMPLIANCE_API_KEY"
```

One caution applies to the invitation list: `null` also appears when text is withheld after a domain claim or an account move.